A developer at a catering company has a personal Claude account under a private email address and plans to use it to answer a scheduling-software vendor's request to apply to Anthropic. That account won't work, since an individual account can't apply. Applying from a vendor's link for zero data retention or Enterprise Frontier Safeguards (in beta) happens in the Verification Portal, Anthropic's site for applying to programs, and has three prerequisites. The applicant needs the Organization Admin role in the company's organization on the Claude API. The same role is needed in each organization already linked to that one in the portal. The sign-in must use a work email address on the company's domain. If the developer lacks any of these, the task belongs with a colleague who meets all three.